**`client.organization.users` (Anthropic TypeScript SDK)**

`client.organization.users` holds four methods for an organization's users in the Anthropic TypeScript SDK. `retrieve` calls GET /v1/organizations/users/{user_id} and `update` calls POST on that path; each returns an `OrganizationUser`. `list` calls GET /v1/organizations/users and returns an `OrganizationUsersPage`. `remove` calls DELETE /v1/organizations/users/{user_id} and returns a `UserRemoveResponse`. Its name is `remove`, not `delete`, and the namespace has no `create` method.

```
client.organization.users.retrieve(userID) -> OrganizationUser
client.organization.users.update(userID, { ...params }) -> OrganizationUser
client.organization.users.list({ ...params }) -> OrganizationUsersPage
client.organization.users.remove(userID) -> UserRemoveResponse
```